**`container` objects in a turn that pauses**

`container` is an object that a Claude API response can return, and it adds a requirement to the Resumable Messages beta (header `resumption-2026-10-08`). Once any response of a turn has returned one, each request that resumes the turn must send the container ID. The ID to send is the latest one. The rule covers every resuming request of that turn, including the second and later ones.